# Reference: controlling an Apple Vision Pro simulator in Claude Code Desktop

The iOS Simulator pane in Claude Code Desktop (public beta, macOS; Pro, Max, Ultra, Team, and Enterprise plans, except Enterprise organizations with a HIPAA configuration enabled; not with a third-party provider) can run a visionOS app. This needs Claude Desktop v18.35363.0 or later, the visionOS simulator runtime, and an Apple Vision Pro simulator.

**Opening it.** Tell Claude which simulator to use when you ask it to run the app. The pane's controls can also switch to the Apple Vision Pro simulator, detach it, and save screenshots and recordings.

**Using the app**

| To do this | Do this in the pane |
| :- | :- |
| Tap | Click the simulator's screen |
| Enter text | Type |
| Pinch and hold | Click and hold |
| Pinch and drag | Drag |
| Open Home View | Click **Home** under the screen |
| Two-handed zoom | Ask Claude to zoom |

**Navigating the simulated room**

| Action | Pad | Mouse | Keyboard, after clicking the screen |
| :- | :- | :- | :- |
| Look around | Arrow on **Look** | Right-drag or **Control**-drag | **Option** with an arrow key |
| Move forward, back, or sideways | Arrow on **Move** | Scroll on the screen | **Option+Shift** with an arrow key |

Both pads sit next to the simulator's screen. Between them is the **Reset view** arrow, which restores the starting view.

**What Claude can't do.** Tapping and typing in the app are within Claude's reach, while looking around and moving through the room are not. When the app's window has left the view, bring it back yourself with the look or move controls before asking Claude to check the app.